A caller who asks to create or update a Zoom meeting receives an immediate REST result in the reference architecture of the partner-built Zoom plugin's REST + webhooks guide. Producing that result takes token handling by an OAuth token manager, the create or update call by a REST API worker, and a persistence layer for meeting state plus idempotency keys. These three components sit behind one service on the synchronous path, which the guide names the Orchestrator API.